**Leaving the API key out of Go code**

A Go program can call the Claude API without writing its key into the client constructor. In the Anthropic SDK for Go, passing the key by hand is optional:

```go
client := anthropic.NewClient(
	option.WithAPIKey("my-anthropic-api-key"), // defaults to os.LookupEnv("ANTHROPIC_API_KEY")
)
```

Remove the `option.WithAPIKey` line and the client falls back to its default, a value looked up in the environment through `os.LookupEnv`. The variable that holds this default key is named `ANTHROPIC_API_KEY`.